**The `gap` envelope**

The `gap` envelope is a webhook control message in the Model Context Protocol Events extension (SEP-3415, created 2026-10-05, Final). A server POSTs it to the callback URL when it detects a gap between subscription refreshes.

```json
{"type":"gap","cursor":"<fresh>"}
```

The `cursor` is a fresh value of the opaque, server-defined position that lets a client resume. On receiving the envelope, the client persists that value and handles the message as `truncated: true`, the signal that events were skipped.